Fatima administers containers on several hosts. After an update, Claude Code asks her approval before a container command that points at another machine, and again before a file-inspection command that used to run unasked.

Both prompts came with Claude Code 2.1.214. That release added permission prompts for `docker` commands, including the Podman `docker` shim, when they carry daemon-redirect flags. Such commands previously ran without one. The flags named are these, along with Podman's remote mode:

```
--url
--connection
--identity
```

The same release made `file` commands require permission when they use `-m`/`--magic-file` or `-f`/`--files-from`. Before, they were auto-allowed as read-only.

So when Fatima sees a prompt for a `docker` command with `--connection`, or for `file` with `--files-from`, it is expected behavior from 2.1.214, and she decides whether the command runs.